Earnings, instapay availability, savings goals, pay autosave enrollment and rewards conversion rates each appear in a tool name when Claude is connected to OnePay accounts:

```
get_atwork_earnings
get_atwork_instapay_availability
get_savings_goals
get_pay_autosave_enrollment
get_rewards_conversion_rates
```

The first two share the prefix `get_atwork_`. The Claude marketplace lists this group under the integration named OnePay, which has 20 tools in total.